`content_block_stop` and `message_stop` are the two closing events in a Claude API message stream, and they close different things. `content_block_stop` ends the current content block, whether it is a thinking block, a redacted thinking block or a text block. `message_stop` ends the entire message. When Claude Sonnet 5.5 streams extended thinking followed by an answer, each of those blocks gets its own `content_block_stop`. The Python loop below reads a `stream` opened with `client.messages.stream`.

```python
for event in stream:
    if event.type == "content_block_stop":
        print("--- Block finished ---")
    elif event.type == "message_stop":
        print("\n--- Message complete ---")
```